`type`, `text` and `cache_control` are the three keys of a cached system prompt block in the Anthropic Ruby SDK. The hash sits inside the array passed to `system_:`, the keyword for the system prompt. `type` is `"text"`, `text` holds the prompt, and `cache_control` is the prompt caching marker. When the array holds several blocks, set the marker on the last one.

```ruby
message = client.messages.create(
  model: :"claude-opus-5-6",
  max_tokens: 16000,
  system_: [
    { type: "text", text: long_system_prompt, cache_control: { type: "ephemeral" } }
  ],
  messages: [{ role: "user", content: "Summarize the key points" }]
)
```